A DevOps agent gains a new deployment tool once its investigation phase ends. The developer waits until the conversation history has just been compacted, adds the tool to the request's `tools`, and receives a 400 error from the Claude API.

Some Claude models run a prefix check. On those models, a request that edits the system prompt or `tools` can be rejected with a 400, and a natural break such as the first request after a compaction does not exempt it. Anthropic saw this on Claude Opus 5.5 and Claude Fable 5.2 when earlier thinking blocks were sent back.

The fix is to leave the system prompt and `tools` as they were and deliver the change in `messages`, where the platform in use supports that. For the deployment tool, that means adding it in a message. Adding, removing, or turning off tools this way is in beta.